**Q: I'm new to all this, so sorry if it's obvious. When Claude is connected to Retool through the plugin, which of its tools deal with apps? Is there one for making an app?**

Three of the 23 tools in the Retool plugin for Claude deal with apps: `retool_generate_react_app`, `retool_list_apps` and `retool_get_app`. The one named for producing an app is `retool_generate_react_app`, whose name refers to generating a React app. The remaining two are named for listing apps and for getting an app. Building apps also opens the plugin's tagline in the Claude marketplace, which reads "Build production apps and manage Retool with AI agents."